`BetaManagedAgentsMemoryToolConfig` is an object in the Managed Agents API on Amazon Bedrock. It is the configuration for one specific memory tool, with every default filled in. It has four fields:

- `type`: the same value as `name`.
- `enabled`: a boolean.
- `name`: the memory tool identifier, such as `memory_read` or `memory_write`.
- `permission_policy`: the permission policy for tool execution.

The `type` and `name` fields both use the type `BetaManagedAgentsMemoryToolName`.